Having tried the context forecast from Anthropic's playground repository in a one-off session, a game developer named Lukas decides to keep it. He now wants a proper installation, with the freedom to pick only the add-ons he likes.

For the mods in anthropics/claude-code-playground, which are Claude Code plugins with a hooks module, the route is a local marketplace. Lukas goes into the `claude-code/mods` folder of his clone, registers that folder as a marketplace, and then installs each mod he wants:

```bash
claude plugin marketplace add ./
claude plugin install token-weather@claude-code-playground-mods --scope user
```

The `./` refers to the current folder, so the first command must be run from inside `claude-code/mods`. In the second, the part after `@` is the marketplace's name, `claude-code-playground-mods`. The Claude Code plugins documentation explains how marketplaces work and how to review a plugin before installing it. The mods need Claude Code 2.1.287 or later.